A recorded strip is the safe way to remove thinking blocks after the Claude API rejects a request with the preserved-thinking 400. Two properties define it. It is deterministic, so the same blocks are removed every time the history is built, and it is recorded, so later turns know that the removal happened. Lacking these, the harness rebuilds the next request with the refused blocks back in place. That request fails as well, and so does each one after it for the remainder of the conversation.